Consider a user who left an RBAC (role-based access control) group partway through a date range and kept using Claude on later days. If a Claude Enterprise organization calls List User Activity (`GET /v1/organizations/analytics/users` in the Claude API, with a `read:analytics` key) using `filter[]=rbac_group_id:{id}`, the most recent active day shown is the final one on which that user was active as a group member. Days outside any `filter[]` are ignored, in line with the row's other metrics. Where last-activity reporting is enabled, this filtered day is returned as `last_activity_date`.